When a script has to see which user profiles exist, the request is GET /v1/user_profiles, and in the Anthropic Python SDK the result arrives as `SyncPageCursor[UserProfile]` from `client.user_profiles.list`. Removing one of those profiles takes its ID and a DELETE to /v1/user_profiles/{user_profile_id}. That call gives back a `DeletedUserProfile`, and the method that makes it is `client.user_profiles.delete`, whose only listed argument is `user_profile_id`.

```python
# client: SDK client; params: request parameters
profiles = client.user_profiles.list(**params)         # SyncPageCursor[UserProfile]
result = client.user_profiles.delete(user_profile_id)  # DeletedUserProfile
```